**"Letting the platform shift under the loop"**

"Letting the platform shift under the loop" is a failure mode of eval hill-climbing on a Claude-powered app in which the serving platform or harness changes its execution semantics mid-run. Environment reuse, batching and defaults are examples of what can change, and afterward the rounds are no longer comparable. The remedy has two parts: pin the eval runner and its dependencies for the whole loop, and verify from run artifacts any semantics the eval relies on, such as one environment per case.